Working from a train with patchy wireless, a backend developer named Leif tried to start work from his GitHub repository in Claude Code and got a message he hadn't seen before:

```
The GitHub App preflight failed transiently (network or service hiccup) — retry in a moment to start from GitHub instead
```

His first thought was to reconnect his accounts. The message points to something simpler. A preflight is a check made before starting, and "transiently" means that it failed because of a temporary network or service problem. The remedy is to retry shortly. Claude Code words account and policy problems differently, as in `GitHub isn't connected to your Claude account, so this repository can't be cloned in the cloud` or `Your GitHub organization requires single sign-on`. Leif sees neither of those, so he leaves his setup alone, waits a moment and runs the same command again.